**A response that calls `wait` next to another tool**

All tool calls of one Claude response are answered in a single `user` message on the Messages API. Any delay for one call therefore delays the first result of the others. For an application using async tools, this means that a `wait` call arriving beside another call, including a server tool call or MCP connector call that has no result, gets its answer without a pause. The same goes when nothing is running, since no result could ever come. In both cases, the application skips holding the wait call.